`client.messages.create(...)` is the Python call that a non-streaming tool loop uses to send a request to the Messages API on Claude Platform. The loop sends a request, waits, and receives each response only when it is complete. During the whole exchange Claude picks a tool and writes its input, the app's code runs the tool, and Claude writes the answer. Since the code sees nothing until a response is finished, the UI has nothing to display while Claude writes, and a user may watch a spinner for as long as eight seconds.